**Who interprets subscription arguments for broadcast MCP events**

Subscription arguments mean whatever the server author defines (filters, globs, transforms), so a Model Context Protocol (MCP) SDK cannot evaluate them generically. SEP-3415 (Events Extension, 2026-10-05) therefore has the author own filtering and shaping through two optional hooks, each given the event, the arguments and a `ctx` with principal and request metadata. Omit the filter and all subscriptions for the name receive the event; omit the shaper, which could expand, thin or redact a payload, and it is delivered unchanged. The non-normative Python guidance calls them `match` and `transform`.

```python
@server.event(name="incident.created", ...)
class IncidentCreated:
    @staticmethod
    def match(ctx: Context, event: Event, arguments: dict) -> bool:
        sev = arguments.get("severity")
        return sev is None or event.data["severity"] == sev

    @staticmethod
    def transform(ctx: Context, event: Event, arguments: dict) -> Event:
        if arguments.get("redact_pii"):
            return event.replace(data={**event.data, "reporter": None})
        return event
```